# Troubleshooting: Claude Code self-hosted runner after updating to 2.1.328

Each entry traces a symptom to a change in Claude Code 2.1.328, dated November 19, 2026.

**The built-in `gh api` no longer works.**
Check whether your settings guard Claude's GitHub tools by name. Where they do, the release turned the runner's built-in `gh api` off by default. To switch it on:

```text
--use-anthropic-gh true
```

**A session is refused sooner than it used to be.**
On a runner at `--capacity 1`, look at the path of each repository that the session pushes to. The release moved the refusal earlier when such a path is a symbolic link. It also added `--repository-folder`, which at `--capacity 1` names the folder that sessions use for a repository. That folder takes the place of the repository's path under the base folder, which can't be a symbolic link.

**A claude.ai connector is denied in runner sessions.**
Search the `deniedMcpServers` setting for an entry of the form `claude.ai <name>`. Version 2.1.328 extended such entries so that they apply to the named connector in self-hosted runner sessions and in cloud sessions too.

**It is unclear which variable holds the session UUID in a hook.**
Two variables are available. The release changed the runner to set `CLAUDE_RUNNER_SESSION_UUID` and `CLAUDE_CODE_REMOTE_SESSION_UUID` together, for the session and for three of its hooks: `checkout`, `post-session` and `spawn-runner`. If one is missing, confirm the installed version with `claude --version`.